**One skill for relationships: /donor-and-funder-relations**

The fundraising skills in Claude for Nonprofits, a plugin used in Claude Cowork, reach beyond finding funders and reporting on grants. They also cover checking fit for a grant, writing a letter of inquiry or proposal, handling funder calls before and after, thanking donors, and drafting the year-end appeal. A user begins any of these by describing the task and sharing documents. The last three belong to a single skill, `/donor-and-funder-relations`.

For a funder call, the user names the person on the other end and says what the call should achieve. Claude draws on the organization's records and on public sources to prepare a brief. The user should ask Claude what it couldn't find and track down those details ahead of the call. Once the call is over, the user's notes become the input: Claude writes them up and drafts a thank-you note.

Donor thanks begin with this year's gift records. From them Claude writes each letter, including the gift's amount, date, and purpose, and then produces a list of letters that need a closer look. The user reads the listed letters before the others.

The year-end appeal takes two inputs, gift records and one program story, and the person in that story must have agreed to share it. Claude bases the appeal on both. The user then reads for any figure or story that they didn't supply. When Claude can't cite a source for such an item, it comes out of the appeal.